**swift-lsp: getting SourceKit-LSP on macOS**

swift-lsp, Anthropic's Claude Code plugin for Swift code intelligence, uses the SourceKit-LSP language server, which is included with the Swift toolchain. On macOS there are two documented ways to get it. One is to install Xcode from the App Store. The other is to install Swift with this command:

```bash
brew install swift
```

After either installation, `sourcekit-lsp` should be available in the PATH.